**Q: I'm new to this. The Claude Cookbook summarization example seems to want my API key pasted straight into the Python code. Do I have to do it that way?**

No, pasting it is only one of two options. "Summarization with Claude" (Claude Cookbook, August 7, 2024) creates the client with the Anthropic Python SDK like this:

```python
import anthropic

api_key = "ANTHROPIC_API_KEY"  # Replace ANTHROPIC_API_KEY with your actual API key
client = anthropic.Anthropic(api_key=api_key)
```

The string `"ANTHROPIC_API_KEY"` is a placeholder that you swap for your real Claude API key. To keep the key private, the guide suggests putting it in a `.env` file and loading that file instead of writing the key in the code:

```python
from dotenv import load_dotenv
load_dotenv()
```

These two lines are commented out in the guide's setup, so uncomment them if you choose that route.